A new associate at a small IP firm wonders why two colleagues can describe the same knockoff to the same tool and get memos shaped differently. The explanation lies in the first step of the `infringement-triage` skill, part of the ip-legal plugin in Anthropic's claude-for-legal repository. The skill, which flags infringement factors without reaching a finding, tells Claude to begin by reading the practice profile, a configuration file describing the user's practice:

```
~/.claude/plugins/config/claude-for-legal/ip-legal/CLAUDE.md
```

Claude is to pull five items from it, each under its own heading:

- Role, from `## Who's using this`
- Enforcement posture, from `## Enforcement posture`
- Where rights are registered and enforced, from `## IP practice profile`
- Integrations, from `## Available integrations`
- Decision posture, from `## Decision posture on subjective legal calls`

Two users with different profiles therefore supply different settings before any factor is walked.